A help desk technician at a company on a Team plan has two complaints in the queue. One colleague can't continue her folder-based project from a browser. Another started a task and found that Claude wouldn't click or type on his screen. Both message boxes show separate **Chat** and **Cowork** options, the legacy Claude interface, where Claude Cowork has two extra limits on Team and Enterprise plans. First, a project tied to a local folder supports Cowork sessions on desktop only, so the first colleague should run those sessions in Claude Desktop. Second, computer use, the feature in which Claude clicks, types, and navigates the screen, doesn't work in tasks started with the **Cowork** option, which accounts for the second ticket.